Because DMCA takedown work in Anthropic's ip-legal plugin relies on the user's approval matrix and practice profile, it does not go ahead until setup is done. Setup counts as incomplete when `~/.claude/plugins/config/claude-for-legal/ip-legal/CLAUDE.md` is absent or holds `[PLACEHOLDER]` markers. In either case Claude is instructed to halt and send the user to `/ip-legal:cold-start-interview`. Reading that profile file is the first instruction of the `/ip-legal:takedown` skill in the anthropics/claude-for-legal repository.